**Matching streamed fragments to the right content block**

A streamed Claude Messages API response can contain a series of content blocks, so a client needs to know where each fragment belongs. The `index` field identifies the block, and it appears on the event that opens a block, on each update, and on the event that closes it. A text block begins as `{"type": "text", "text": ""}` and gets its words from the `text` field of `text_delta` deltas. The opening event is `content_block_start`, the updates (at least one) are `content_block_delta`, and the closing event is `content_block_stop`.

```json
{"type": "content_block_delta", "index": 0, "delta": {"type": "text_delta", "text": "!"}}
```